The MCP Registry, the official registry of Model Context Protocol (MCP) servers at `registry.modelcontextprotocol.io`, removes servers that contain illegal content. Under its moderation policy, illegal content includes obscene content, copyright violations, and hacking tools. The registry is in preview and makes no guarantees about moderation, so a server with illegal content may still be listed if it has not yet been removed.